`kms:DescribeKey`, `kms:Encrypt`, and `kms:Decrypt` are the permissions on the key that your IAM principal needs when it attaches a customer-managed encryption key (CMEK) to a workspace on Claude Platform on AWS. They are required together with either `aws-external-anthropic:UpdateWorkspace` or `aws-external-anthropic:CreateWorkspace`. If you also want to pick the key from a list, which is optional, the principal needs `kms:ListKeys` and `kms:DescribeKey`.